**What should monitoring watch so we notice when the agent has refused or errored out?**

Three things, for a Claude Managed Agents session with async tools. Read `session.error` events. Check `stop_details.type` for `refusal` on every idle, including one whose stop reason is `requires_action`. In Python:

```python
if event.type == "session.error":
    print(event.error.message)
elif event.type == "session.status_idle":
    if event.stop_details and event.stop_details.type == "refusal":
        print("The agent refused")
```

Third, watch for silence. A refusal or error can stop the agent while its scripts stay open. Only an idle reports a refusal, and that idle might never come, so a `running` session that has gone quiet can need a `user.message` or a `user.interrupt` from you.